When working with Claude, a person can ask three questions both before and after a task: what the output is, how the task is approached, and how Claude engages along the way. Claude Academy's AI Fluency Framework labels these Product, Process and Performance. Specifying them up front yields Product, Process and Performance Description, and assessing them afterward yields Product, Process and Performance Discernment.